The `supplier-quote-request` skill in Claude for Manufacturing includes the incumbent supplier on its candidate list for comparison. When a sourcing event is triggered by a supplier-caused flag, the implicated supplier is the one treated as the incumbent. The skill does not settle whether that supplier gets invited to bid again. Inviting it back is the buyer's call, and the candidate list states this instead of deciding the question.